**We're on Google Cloud. Is Managed Agents an option?**

*I'd heard Claude Managed Agents was only on Anthropic's own API. We work on Google Cloud, and a sister team is on AWS. Are we both shut out?*

Neither team is. Claude Managed Agents is available in beta on four platforms:

- Claude API
- Amazon Bedrock
- Claude Platform on AWS
- Claude Models on Google Cloud (Anthropic managed)

For you, the relevant entry is Claude Models on Google Cloud (Anthropic managed); the AWS team has Amazon Bedrock and Claude Platform on AWS. The status is beta on all four, and the feature's beta header value is:

```
managed-agents-2026-04-01
```